**Q: In the Claude Academy tutorial, what does that "Connect" button in the MCP Inspector actually do? I want to understand the step before copying it.**

In version 1 of the MCP Inspector, which that tutorial's pictures and video show, the "Connect" button sat on the left side when you first opened the page. Clicking it started your MCP server and loaded its tools. Before that click, the status read "Disconnected". You probably won't be copying the step literally, because `mcp dev` in the Python MCP SDK now starts version 2, which needs Node.js 22.19 or later. There you turn on the switch on your server's card instead of clicking "Connect".